**Unlinking customers via Claude's revoke endpoint. Which errors can I fix in my code, and which need Anthropic?**

In Claude Platform OAuth (beta), these `invalid_request` causes at the revocation endpoint are yours to fix: sending none or more than one of `token`, `connection_id`, and `user_profile_id`, sending a malformed ID, or putting a credential in the URL query string. A valid body has the client authentication parameters and exactly one target:

```json
{
  "client_id": "YOUR_CLIENT_ID",
  "client_assertion_type": "urn:ietf:params:oauth:client-assertion-type:jwt-bearer",
  "client_assertion": "YOUR_JWT",
  "connection_id": "ocon_01HV9Z"
}
```

`unauthorized_client` means your app isn't set up for the request. For that one, contact Anthropic support, or your Anthropic account team if you have one.